**I don't want an AI silently overwriting my draft. Is there a way to see each change Claude makes in Word before it sticks?**

Enter tracked changes mode in Claude for Word, the add-in that brings Claude into Microsoft Word on Pro, Max, Team, and Enterprise plans. In that mode Claude's edits land as tracked revisions. The original text stays visible as a deletion, the new text appears as an insertion, and all of it is reviewable in Word's native review pane, where you accept or reject each revision.

Suppose you ask, "Rewrite section 4.2 to cap damages at 12 months of fees, and make it mutual." You'd see the removed wording and Claude's replacement marked up in the document. Review every edit before accepting it.